**Q: In my ASM output I wrote the manifest as an object, set the detection type to "absorbance" and used "emission wavelength setting". I assume that matches what instrument-data-to-allotrope expects?**

It doesn't. All three choices appear in the list of common mistakes in the instrument-data-to-allotrope skill, part of the bio-research plugin in Anthropic's knowledge-work-plugins repository. The skill converts lab instrument files to Allotrope Simple Model (ASM) format and gives these corrections:

| Mistake | Correct approach |
|---|---|
| Manifest as an object | Use a URL string |
| Lowercase detection types | Use "Absorbance", not "absorbance" |
| "emission wavelength setting" | Use "detector wavelength setting" for emission |

Change the manifest to a URL string, capitalize the detection type and rename the emission field.